Some providers do not support server-side refusal fallbacks, the beta feature that new Claude Fable 5.2 (`claude-fable-5-2`) code should otherwise enable through the `fallbacks` parameter. A Java application on such a provider can handle the fallback on the client side instead. The Claude Java SDK supplies a class for this, `BetaRefusalFallbackInterceptor`, and `FallbacksExample.java` in the SDK repo shows it in use.